On election night, a newsroom's headline drafter hits its request ceiling, and errors reach the editors' screens. The developer is puzzled: weeks ago she listed backup models and deleted her retry code, assuming the backups would cover any failure.

What she enabled was server-side fallback, a beta on the Claude API (header `server-side-fallback-2026-07-01`) set through the `fallbacks` field. It has exactly one trigger, which is a refusal from a safety classifier. A rate limit error is not such a refusal, and neither is an overload error, so neither one sends the request to a fallback model. The error comes back to the caller.

Handling those two errors remains the client's job. She restores retry logic for rate limit and overload errors and leaves `fallbacks` in place for classifier refusals.